**Q: My Claude Code session died halfway through a /math-proof:solo run. I believe rerunning it on the same problem picks up where it stopped. Correct?**

Yes, provided the same run directory is used. The math-proof plugin's solo skill checks whether `DIR/notes.md` already exists in the run directory DIR. If it does, and `DIR/problem.md` matches the problem you gave (ignoring differences in whitespace and line endings), Claude is told to continue from the last point recorded rather than start over. Reasoning that was never written down is lost.

Two cases stop the run instead. One is a directory holding work on a different problem. The other is a directory whose notes and proof.md record the solution as complete, in which case Claude also says where proof.md is. In both, it points out that `DIR=<another directory>` starts fresh.